# Day 29 in the life of a Claude batch

Count 29 days from the moment a batch of Claude requests is created, and you reach the end of its download window. The clock starts at creation, so it is already running while the requests are being processed. After the window closes, a developer can still look at the batch, but the outputs are unavailable. Work handled this way depends on asynchronous storage with 29-day retention, which is why zero data retention (ZDR) does not cover the Message Batches API.